**Q: Let me check that I have the setup straight for the Legal Productivity Plugin. I install it, write down our negotiating positions somewhere, and then hook up our tools?**

A: That matches the three-step quick start for the Legal Productivity Plugin in Anthropic's anthropics/knowledge-work-plugins repository.

1. Install the plugin:

```
claude plugin marketplace add anthropics/knowledge-work-plugins
claude plugin install legal@knowledge-work-plugins
```

2. Configure your playbook. The "somewhere" is a local settings file named `legal.local.md`, which holds your team's negotiation playbook, risk tolerances and standard terms.
3. Connect your existing tools via MCP (Model Context Protocol). The plugin works best with these connections in place, and Slack, Box, Egnyte, Atlassian and Microsoft 365 are among its pre-configured servers.